A code-migration service splits a repository among several helper agents in a multiagent Claude Managed Agents session. Its progress bar ticks as each helper finishes, then waits forever for one more tick from the lead agent.

The ticks come from the webhook `session.thread_terminated`, which covers child threads only. A child thread is the thread a subagent works in, and the event fires when that child completes its work or when the thread is archived. The primary thread never produces it. The primary thread's end surfaces as a different webhook type, `session.status_terminated`, which fires on completion or on error.

Subscribe the endpoint to both types in Console under Manage -> Webhooks. Use `session.thread_terminated` for per-helper progress, remembering that archival also triggers it, and use `session.status_terminated` to close out the whole job.